Trail crews in a volunteer hiking club share a work list kept by an assistant. Asked to add a task after line 40 of a 12-line list, the developer's code quietly tacked it onto the end. With the Claude API's memory tool, the application runs file operations under `/memories`, and the `insert` command (which adds text after line `insert_line`) has a recommended error for a line number out of range:

```text
Error: Invalid `insert_line` parameter: {insert_line}. It should be within the range of lines of the file: [0, {n_lines}]
```

For this list, the message would name `40` and the range `[0, 12]`, which shows Claude the valid positions. A missing file has its own shorter string, `"Error: The path {path} does not exist"`. Each goes into the tool result's `content`, with `is_error` set to `true`.